**Q: Which `status` value marks a deleted cloud session in the Compliance API?**

None does, because deleted remote sessions are never returned. The sessions that you do get from `GET /v1/compliance/apps/sessions/remote` (Claude Enterprise only) have a `status` of `pending`, `active`, `paused`, `archived` or `failed`.

The one to treat specially is `pending`. It means the session is still being provisioned and has no transcript yet. Until provisioning completes, `GET /v1/compliance/apps/sessions/remote/{session_id}/messages` returns 404 for that session, so fetch its transcript later rather than treating it as gone. New statuses may ship, so let unrecognized values pass through your handler.